**Connect workload wizard for Microsoft Entra (AKS)**

The **Connect workload** wizard in the Claude Console sets up Anthropic's side of Workload Identity Federation (WIF), which lets a workload trade an identity provider's token for a short-lived Claude API access token. For a pod on Azure Kubernetes Service (AKS) that uses Entra Workload Identity, open the Workload identity page at `platform.claude.com/keys/workload-identity`, click **Connect workload**, and pick the **Microsoft Entra** tile. The wizard walks through three steps: registering the federation issuer, creating a service account, and creating a federation rule. You can send the same values to the Admin API instead of entering them in the wizard.